**"Cost & duration" in the feasibility report**

"Cost & duration" is a required part of the report produced by the feasibility prompt (00) of Anthropic's Claude Code Migration Kit. It gives a banded, order-of-magnitude token estimate derived from the surveyed repo. A precise number is forbidden "because precise predictions will be wrong and erode trust." The drivers are shown explicitly: file count × review topology (implementer, two reviewers, fixer per unit) × referee price. After that come estimated wall-clock and active-attention minutes for each step.